An animator has signed her own written rules for using AI and would like something that shows she completed the training behind them. She searches the lesson page for a certificate and does not see how finishing the exercise leads to one.

In Claude Academy's AI Fluency for Creative Work course, the certificate is earned through a short assessment. That assessment follows the "Putting It All Together" lesson, the one with the 12-minute video about an illustrator's workflows and the "Your Personal AI Use Policy" exercise. Her order of work is to watch the video, assemble her policy, stress-test it against three real situations, sign it and answer the lesson's reflection questions. The step after the lesson is the short assessment, which she takes to earn her certificate.